**We tried an older Claude model for pulling data out of batches of images. Is it worth retesting with Opus 4.5 or 4.6?**

A retest makes sense. Claude Opus 4.5 and Claude Opus 4.6 have improved vision capabilities compared with previous Claude models. They do better on image processing and data extraction tasks, and the improvement shows particularly when multiple images are present in context, which describes a workload where you send several images together.

The gains also extend to computer use. There, Claude Opus 4.5 and Claude Opus 4.6 interpret screenshots and UI elements more reliably than earlier Claude models, so an agent that reads the screen to do its work benefits too.